**Error: `fallback_credit_token: does not belong to this workspace`**

```text
fallback_credit_token: does not belong to this workspace
```

The API returns this 400 `invalid_request_error` when a retry carrying a fallback credit token comes from a workspace other than the one that was refused. Fallback credit is the beta feature (`fallback-credit-2026-07-01`) for retrying a refused request on another model without a second charge for caching the conversation. To redeem the token, send the retry from the workspace that got the refusal. Amazon Bedrock and Claude Models on Google Cloud (Google managed) have no workspaces and bind the token to the caller identity.